The middleware hook of the Anthropic SDK, known also as the interceptor hook, gives an application two moments to run its own code around a Claude API request. The first comes before the HTTP client sends the request, and the second comes after the HTTP client receives the response. At the first moment, a middleware can inspect the outgoing request or replace it. At the second, it can inspect the incoming response or hand back a replacement. Every registered middleware has these abilities in both directions.